Sofia maintains her team's automation around Claude Code. Months ago someone wrote a small check that runs alongside Claude's work, and nobody touched it since. After an update, calls that used to go through are being stopped, and she can't see what changed on her side.

The check is a hook, and the likely suspect is its output. If it prints this every time it runs, it may now be blocking calls:

```
"decision": "block"
```

Claude Code 2.1.326 changed a hook's `"decision": "block"` to hold in more cases, so a hook that always prints one may start blocking calls. Sofia's fix is to read the hook's output and have it print the block only when it means to stop a call. The transcript helps: since the same release, a hook that stops Claude appears in yellow with the reason shown under it.